**Permissions audit: what to verify for each kind of Claude in Amazon Bedrock caller**

An auditor reviewing an AWS account that calls Claude in Amazon Bedrock (the Messages API on the `bedrock-mantle` endpoint) can work through one account-level check and then one check per authentication path.

**The account.** Confirm that Amazon Bedrock model access is enabled for every Claude model in use. Bedrock applies its criteria to each model individually, so access to one says nothing about another. A missing AWS CLI is not a finding: the CLI is optional and only helps with managing credentials.

**Callers using a Bedrock service role.** Look for `iam:PassRole` on the service role's ARN. The administrator who provisioned the role grants this to developers, and Bedrock takes on the role for them at the time of each API call.

**Callers using an IAM assumed role.** Two policies matter. The trust policy should name the identity provider, which can be SAML, OIDC or AWS Identity Center. The permissions policy should grant `bedrock-mantle:CreateInference` on the permitted model ARNs and no others. Developers sign in through the corporate provider, assume the role and sign requests with temporary credentials from AWS STS, in sessions that cannot exceed 12 hours.

**Callers using a bearer token** (an Amazon Bedrock API key). First find the identity behind the token. For a short-term token, that is the IAM identity that generated it; for a long-term token, it is the IAM user that owns it. Whichever identity it is must hold both of these actions:

```text
bedrock-mantle:CallWithBearerToken
bedrock-mantle:CreateInference
```

An identity with only one of the two does not meet the requirement.